# Worked Example: Three Failures in a Zoom WebSocket Service

Suppose a developer is bringing up a service that listens for Zoom events over WebSockets. She uses the fast decision tree from the WebSockets preflight runbook in the Zoom plugin, a partner-built Claude plugin in the anthropics/knowledge-work-plugins GitHub repository.

**The connection closes.** For a refused or closed connection, the tree offers three causes: an invalid token, a wrong URL, or a subscription config issue. She begins with the token, confirming that the token response is JSON and includes `access_token`. Had authentication been failing only intermittently, the runbook would have sent her to look for clock skew and stale cached tokens, and it advises recording the expiry and refreshing proactively in any case. Her token is fine, so she compares URLs. The runbook calls for the exact WebSocket URL from the Zoom subscription config, with the access token attached as the protocol or headers require. Hers was mistyped.

**It connects, but nothing arrives.** The tree attributes this to wrong event selection or to an absence of triggering activity. She reopens the subscription, which must use the WebSockets delivery type and have the required event types selected and saved. She had never saved her selection.

**Events arrive more than once.** Event storms and duplicates point to missing dedupe or idempotency logic. Following the runbook's advice on event processing, she makes her handlers idempotent, so a repeated event changes nothing further. She also logs event IDs and delivery timestamps and reviews her assumptions about event ordering.